Two code paths exist in an outdoor wedding planner's Python backend: a streaming one for ordinary chat and a non-streaming one for any turn that involves a weather lookup. The author assumed the two could not be combined.

They can. The Python SDK's `client.messages.stream()` takes `tools` and `tool_choice` next to `model`, `max_tokens` and `messages`:

```python
client = anthropic.Anthropic()

tools = [{
    "name": "get_weather",
    "description": "Get the current weather in a given location",
    "input_schema": {
        "type": "object",
        "properties": {"location": {"type": "string"}},
        "required": ["location"],
    },
}]

with client.messages.stream(
    model="claude-opus-5",
    max_tokens=1024,
    tools=tools,
    tool_choice={"type": "any"},
    messages=[{"role": "user", "content": "What is the weather like in San Francisco?"}],
) as stream:
    for text in stream.text_stream:
        print(text, end="", flush=True)
```

The loop over `stream.text_stream` prints Claude's text as it arrives. The tool call streams as its own `tool_use` block, and the backend should execute it only when the stop reason is `tool_use`.